**The entry came back and the agent had access again**

Someone re-adds an MCP server entry before the last server has restarted, and a token still held for a session starts working again. Avoiding that takes a restart of every self-hosted Claude Managed Agents server. The restart comes after the authorization server refuses the agent and its subagents and revokes their tokens, and before other vault credentials for that MCP server are revoked at their issuers. The agent's author isn't blocked and may turn to other allowed agents. These are the later steps for stopping access under workload authorization grants (beta).